Skipping the zip step seemed simple to a developer at a recruiting firm, who passed two open file handles to the upload call for a Claude add-on. The folder structure vanished on the way.

In the Anthropic Python SDK, a bare file object is sent under its base name only. The Plugins API (Claude Enterprise organizations only, `write:plugins` scope) needs each file's path within the plugin, and a `(filename, file)` tuple preserves it:

```python
client = anthropic.Anthropic()

with (
    open(".claude-plugin/plugin.json", "rb") as manifest,
    open("skills/account-research/SKILL.md", "rb") as skill_md,
):
    plugin = client.organization.plugins.create(
        files=[
            (".claude-plugin/plugin.json", manifest),
            ("skills/account-research/SKILL.md", skill_md),
        ],
        marketplace_id="marketplace_01Lp8uM5qS1yG6tV3aW4kQ7r",
    )
```

The first item of each tuple becomes the part's file name. The optional `marketplace_id` selects an organization-owned `manual` marketplace in place of the default library marketplace.